**Workspace trust and partial configuration in Claude Code**

Workspace trust is the approval you give a folder through Claude Code's trust dialog. Until a project has it, Claude Code uses only part of that project's configuration. A session can still begin before trust exists. One typical case is an interactive terminal session, outside any git repository, in a subfolder of a folder you trusted. The other is a `claude -p` or SDK session started in a repository you haven't trusted or, outside a repository, in a folder you haven't trusted directly.